A QA engineer wants a Claude Code automation to log only the prompts that mention "deploy". She put that word in the filter field of her settings entry, yet her command runs on every prompt.

Her automation is a hook, a shell command run at a lifecycle event, and the field is `matcher`. Ten Claude Code events have no matcher support and always fire on every occurrence: `UserPromptSubmit`, `PostToolBatch`, `Stop`, `TeammateIdle`, `TaskCreated`, `TaskCompleted`, `WorktreeCreate`, `WorktreeRemove`, `CwdChanged` and `MessageDisplay`.

Hers is `UserPromptSubmit`, so the check belongs inside the hook's script. Claude Code passes event data as JSON on stdin, and this event includes the `prompt` text:

```bash
#!/bin/bash
PROMPT=$(jq -r '.prompt')
if echo "$PROMPT" | grep -qi "deploy"; then
  date >> ~/deploy-prompts.txt
fi
exit 0
```

The hook still runs on each prompt, but it writes a line only on a match.